`client.beta.organization.rbac_groups` is where the Anthropic Python SDK places Claude Enterprise group operations, inside its beta namespace. Its `retrieve`, `create`, `update` and `delete` methods act on the group itself. The nested `client.beta.organization.rbac_groups.members` resource handles membership through `list`, `add` and `remove`. These methods call the Admin API's group endpoints, so they need an Enterprise Admin API key with the matching group scope.

```python
client = anthropic.Anthropic()

group = client.beta.organization.rbac_groups.create(name="Engineering")
members = client.beta.organization.rbac_groups.members.list(group.id, limit=100)
```